The allowlist at `mcp.allowed_hostnames` has no entries when self-hosted Claude Managed Agents is first set up, and the server connects only to Model Context Protocol (MCP) hosts that appear on it. Agents therefore reach no MCP server until a host is added and the change is applied. Each entry matches one exact hostname, so two subdomains take two lines:

```yaml
mcp:
  allowed_hostnames:
    - mcp.example.com
    - tools.mcp.example.com
```

If the settings file already contains an `mcp` section, edit that section.